Where does the cache marker go on a system prompt written as a bare Java string? The string overload, `.system(String)`, has nowhere to put it, which is a pitfall of prompt caching with the Claude Java SDK. Cache control attaches to a text block, so the prompt text moves into a `TextBlockParam` with a `CacheControlEphemeral`, and the list of blocks is passed to `.systemOfTextBlockParams(...)`.

```java
TextBlockParam rules = TextBlockParam.builder()
    .text(styleGuide)
    .cacheControl(CacheControlEphemeral.builder().build())
    .build();

// on MessageCreateParams.builder()
.systemOfTextBlockParams(List.of(rules))
```